Months before a toy company's developer joined, someone marked a Claude security control as done. Now her internal tool needs to show whom to ask about it, and she has been messaging admins one by one.

The Compliance API's Security posture results endpoint has a field for this. `attested_by` holds the user ID of the person who made the attestation, meaning the recorded statement about the control, and it covers attestations made before she had access. The endpoint does not always return it, so the tool needs a fallback for blanks.

Reading `attested_by` takes `read:org_audit`, or both `read:compliance_org_data` and `read:compliance_user_data`. The first of that pair is enough to call the endpoint but not to read this field. The user ID is personal data, so tell the people who attest before collecting it.